A security architect at a manufacturer built his network on the rule that no user or device is believed without a check. Now that autonomous AI agents are joining, he wants to know if the rule carries over unchanged.

His rule belongs to Zero Trust, which Anthropic's article "Zero Trust for AI agents" defines as "trust nothing, verify everything, and assume breach has already occurred." Anthropic calls it a proven foundation for security leaders, so the architect's starting point stands. The article adds that the principles need new shape for agentic systems, and it lists four forms:

- identities that are cryptographically rooted
- permissions scoped per task
- memory protected against poisoning
- defensive operations that run at the speed of autonomous attackers

These four items are what Anthropic names as the adaptation of Zero Trust to agents.